Sana is troubleshooting a refused action on a machine running Claude Code v2.1.310. The record in her backend says a shell call was rejected, but she can't find the command anywhere in it.

She is reading `claude_code.safety_event`, the OpenTelemetry event sent by v2.1.307 through v2.1.311 and dropped from v2.1.312 on. Its own attributes hold no command text, file paths, host names, or MCP server and tool names. The record isn't necessarily free of paths, though. It also carries the standard attributes every event has, which can include `workspace.host_paths` and the repository attributes.

To see the command or MCP tool, Sana sets this variable for the session:

```bash
export OTEL_LOG_TOOL_DETAILS=1
```

She then finds the `tool_decision` event with the same `tool_use_id` as the safety event and reads its `tool_parameters` attribute.